**Migrating beta user profile code to Java SDK 3.18.0**

On a beta user profile in the Anthropic Java SDK, two values are read under `external_user_details` as of version 3.18.0, released on 2026-12-07. Its `reference_id` took over from the removed `external_id`, and its `onboarded_at` took over from the removed `external_user_onboarded_at`. Code should likewise read `programs` in place of a third field that the release dropped together with its type, `trust_grants`.